Claude's advanced language understanding lets it assign a support ticket to a class by reading content and context, with no reliance on strict ontological structures (rigid schemes of categories and relations). It excels at applying the underlying rule when a class is specified through conditions rather than through examples. Traditional machine learning classifiers work differently: they often lean on bag-of-words models or simple pattern matching, call for extensive feature engineering, and often struggle when the data is unstructured.